# Timeline: Lotte Homeshopping's Claude-Powered Assistant Moni

This timeline follows Moni, the AI assistant that Korean home shopping operator Lotte Homeshopping built on Claude through the messaging platform Sendbird, as recounted in Anthropic's case study.

**Before Moni.** Product launches suffered significant delays because of communication bottlenecks between quality assurance (QA) teams and product partners. Partners had to verify test reports, documentation and regulatory compliance markings before a product could go live, and the exchanges ran back and forth through multiple channels.

**Evaluation.** The company tried other vendors first. Oh Ju-young of Lotte Homeshopping said: "We conducted tests and POCs with several chatbot providers and were quite disappointed. Sendbird's accuracy and flexibility, paired with Claude, solved the problems others couldn't." POCs are proofs of concept.

**October 2024.** Moni launched, focused at first on fashion partners.

**As of January 2025.** Moni had been extended to additional product categories, among them home appliances and discretionary items.

**In progress at the time of the case study.** Lotte Homeshopping was integrating automated verification systems for regulatory requirements such as KC certification, which is Korea's product safety standard.

**The company's forecast.** Oh Ju-young described the direction this way: "We're transforming AI from a support tool to the primary engine of our quality systems." Oh also predicted a wider reach: "What begins in QA will soon enhance everything from broadcast production to customer service." These statements describe plans rather than completed deployments.